**I assumed `ant` was only for managing agents and environments. For a plain Messages API call, do I still need curl?**

No. The Anthropic CLI (`ant`) exposes every Claude API resource as a subcommand, and the Messages API is one of them. This sends "Hello" to `claude-opus-5-6`:

```sh
ant messages create --model claude-opus-5-6 --max-tokens 1024 --message '{role: user, content: "Hello"}'
```

The request body is assembled from typed flags, so there is no hand-written JSON. `--model` and `--max-tokens` are scalar fields that map directly. `--message` takes a structured value, written here in relaxed YAML with unquoted keys; strict JSON is accepted too. The flag is repeatable, and each additional `--message` appends one more element to the messages array.